Finished matters need to stay readable for retention and conflicts purposes, so the employment-legal plugin in Anthropic's claude-for-legal repository treats ending a matter as archiving rather than deletion. The folder at `matters/<slug>/` is relocated to `matters/_archived/<slug>/`, where it can be read but is not active, and the date of closing is recorded in `history.md`, the matter's dated log. The command that does this is the matter-workspace skill's `/employment-legal:matter-workspace close <slug>`.